Jumping to a matching bracket in vim mode, on its own or combined with d/c/y, is done with the `%` motion. Guidance on OpenTelemetry tracing, covering how to set up trace destinations through the `ant` CLI, sits in the `claude-api` skill. Math written inline as `$…$` or `\(…\)`, or in blocks as `$$` or multi-line `\[ … \]`, is rendered as LaTeX in Claude's VS Code responses. Anthropic shipped all of these in Claude Code 2.1.301.